**My understanding is that a Claude Code cloud session in auto mode still asks for my approval before every command it runs on my computer, so it's safe. Is that right?**

No, on both counts. Anthropic's Claude changelog entry of November 30, 2026 says that in auto mode, Claude Code cloud sessions run commands on your computer without asking each time. It also gives an explicit warning: "Auto mode reduces permission prompts but doesn't guarantee safety." You do confirm when you turn on "Let cloud sessions run commands here in auto mode" in the Claude desktop app, but that confirmation applies to the setting, and the session afterwards doesn't stop to ask on every command. The feature was announced as a research preview on Pro, Max, and Ultra plans.